Mechanics at an auto shop complain that their repair-estimate assistant is "laggy," and the developer can't turn that word into a fix. On the Claude API, latency is judged per completed task, on the wait the application's users actually feel. Here that means one finished estimate.

Four measures name where the wait comes from. Time to first token is how long until the response starts, even if it starts with thinking. Time to first visible output is how long until the first text or the start of a tool call. Time to finish is how long until the response is complete, or for an agent, the whole task. Output speed is tokens per second between the first and last token, thinking included.

She asks whether mechanics mind the blank screen or the wait for the total, then tracks the matching measure.